**Q: Does `ant beta:sessions create` set up the agent and environment for me, or do those come first?**

They come first. A Claude Managed Agents session started from the shell needs an agent and an environment that already exist, and the `ant` CLI command refers to them by ID. The agent ID goes in `--agent` and the environment ID goes in `--environment-id`:

```bash
ant beta:sessions create \
  --agent agent_011CYm1BLqPXpQRk5khsSXrs \
  --environment-id env_01595EKxaaTTGwwY3kyXdtbs \
  --title "Summarization task"
```

The example output for this command is JSON holding the new session's `id` and `"status": "running"`. If you created the two resources from files with `ant apply`, their IDs are in `claude-lock.json`.